# jq cookbook: four questions about a Claude Fable 5.2 fallback response

These recipes assume that `$response` holds the JSON from a Claude Messages API call to `claude-fable-5-2` with the beta `fallbacks` parameter and its `anthropic-beta` header. That parameter tells the API to re-run a declined request on another model. Four locations in the response describe the outcome.

**Who wrote the message?**

```bash
echo "$response" | jq -r '.model'
```

**Did anyone answer?**

```bash
echo "$response" | jq -r '.stop_reason'
```

Having a fallback is no guarantee of an answer, since the second model may refuse as well. The value `refusal` on the final response tells you that the entire chain refused.

**Where did the model switch?**

```bash
echo "$response" | jq -r '.content[] | select(.type == "fallback") | "\(.from.model) declined; \(.to.model) continued"'
```

The `content` array gets one `fallback` block for each model that ran and declined in this turn. Its `from.model` names the model that declined, and its `to.model` names the one that carried on. Empty output proves little: sticky turns, where sticky routing has the fallback model serve the turn, include no `fallback` block.

**Did a fallback model serve this turn?**

```bash
if [ "$(echo "$response" | jq -r '.stop_reason')" != "refusal" ] && \
   echo "$response" | jq -e '[.usage.iterations[]? | select(.type == "fallback_message")] | length > 0' > /dev/null; then
  echo "fallback model served this turn"
fi
```

The served-by signal is an entry of type `fallback_message` in `usage.iterations`, and it covers sticky turns. The first condition guards against the case from the second recipe. Without it, a turn in which the fallback model also refused could be reported as served.